A car-wash chain texts customers the answers that its booking agent produces. The Ruby worker picks the agent's replies out of a Claude Managed Agents (beta) session by comparing each event with a long constant, and that constant vanished in Ruby SDK v2 (Claude API version 2026-10-21).

In v2, a required field with a single possible value is declared as a constant field, as the `type` of `Anthropic::TextBlockParam` already was, and its one-member enum is gone. Compare with the symbol:

```ruby
# Before
event.type == Anthropic::Beta::Sessions::BetaManagedAgentsAgentMessageEvent::Type::AGENT_MESSAGE

# After
event.type == :"agent.message"
```

Nearly all of the affected fields are the `type` of a Managed Agents class under `Anthropic::Beta`. Optional fields are exempt. The `type` of `Anthropic::Beta::BetaManagedAgentsGlobToolConfigParams`, for instance, keeps its enum, and code that refers to it needs no rewrite.